The operations director at a battery research company has received four messages this week. Staff scientists say friends on personal subscriptions have Claude running analyses and searching scientific databases, while their work accounts on the Enterprise plan show nothing of the kind.

They are describing Claude Science, a beta that gives Claude tools for scientific research. On Team and Enterprise plans, it has to be turned on by an Owner or Primary Owner of the organization.

If the director holds one of those two roles, she opens Organization settings > Claude Science, found at claude.ai/admin-settings/claude-science, and turns it on there. Otherwise she asks a colleague who is an Owner or Primary Owner to do it. The scientists then use Claude Science at claude.ai/science. The beta is still rolling out across its supported plans.